**What's the harm in hitting Attest a second time? Worst case it fails again, right?**

The worst case is that it succeeds. When the Security posture page in claude.ai refuses a save because your organization cannot see the attestation's comment, a later attempt is not always refused. In those cases, saving again can delete the hidden comment without showing it to you first.

The other outcome gains you nothing: the page can refuse again. A reload does not end this refusal, and it can apply to every member who can attest, including an Owner, so handing the task to someone with a different role is no fix. Their attempt carries the same risk of deletion.

Stop retrying and contact your Anthropic account team.